**Worked Example: An Invalid Request and an Incomplete Day**

Suppose an analyst builds a recurring report from Google Search Console (GSC) and has added GSC (Search Console) Optimizer - Automations.app to Claude from the Claude marketplace on claude.com. The plugin is a bundle of 12 technical skills spanning property mapping, authorized read queries, pagination, data freshness, filters, GA4 alignment, bulk export and report QA. Two of those areas, filters and data freshness, matter in this scenario.

The first problem is that one of the analyst's Search Analytics API requests is invalid. The matching skill is `gsc-api-filter-compatibility`, which the plugin's listing designates for repairing invalid API requests. It validates the filter operators, the dimension grouping, search appearance, branded classification and compatibility with advanced search scope.

A second problem appears when the analyst places the new report beside an earlier one and suspects that the last day in the new report is incomplete. Here the relevant skill is `gsc-api-freshness-windows`, because both comparing reports and detecting incomplete days are among its listed uses. The skill designs date windows, together with freshness metadata, for Search Console's final, recent and hourly API results.

Later the analyst decides to retrieve data incrementally on a schedule. The same freshness skill applies, since its third listed use is scheduling authorized incremental retrieval.

In this example the two skills answer separate questions. The filter skill addresses whether the request is valid, and the freshness skill addresses which dates the results cover and how their freshness is recorded.